A small team builds a co-writing tool for crime novelists and calls Claude through an SDK. Declined turns interrupt the writers. The team wants to pick the backup models itself, keep a chat on whichever model answered, and avoid editing every call site.

Client-side fallback, in beta on the Messages API, suits this team. It is SDK middleware, code running around each request, that resends a refused request to the next model in a list. Three situations call for it:

- The app uses the SDK, and the API can't retry for its model or platform.
- One setting should cover every request that a client sends.
- The developer wants to choose the fallback models and keep each conversation on the one that answered.

In Python, the team passes `BetaRefusalFallbackMiddleware` to the client and creates one `BetaFallbackState` per conversation. Where server-side fallback is available, it remains the preferred option, needing one request instead of two.